**Sanity connector: schema tools**

The Sanity connector for Claude includes three tools with "schema" in their names, as shown on its Claude marketplace listing:

```
deploy_schema
get_schema
list_workspace_schemas
```

Their names point to deploying a schema, retrieving a schema and listing the schemas in a workspace. The listing also counts schemas among the things a user can set up for an entirely new Sanity project by chatting with Claude.